**The Motion bullet of `<frontend_aesthetics>`, quoted**

Motion is one of the focus areas in `<frontend_aesthetics>`, the sample system prompt Anthropic offers for frontend design with Claude Opus 4.5 and Claude Opus 4.6. The bullet picks a tool for each setting, CSS alone for HTML and the Motion library for React if it is available, and it ranks one strong moment above many small ones:

```text
- Motion: Use animations for effects and micro-interactions. Prioritize CSS-only
solutions for HTML. Use Motion library for React when available. Focus on high-impact
moments: one well-orchestrated page load with staggered reveals (animation-delay)
creates more delight than scattered micro-interactions.
```